In a Ruby app for a co-working space, Claude can extend meeting-room bookings, and the community manager may say no. The developer set `max_iterations` on the Claude API SDK tool runner (beta) and assumes it caps the back-and-forth of requests and refusals.

It doesn't cover those turns. Calling `runner.feed_messages(...)` inside `each_message` is Ruby's take-over, in which the app answers the tool calls itself. It does stop the function, but `max_iterations` doesn't count turns taken over this way, so the app keeps its own count:

```ruby
refusals = 0
runner.each_message do |message|
  next unless manager_refuses?(message) # the app's own check
  refusals += 1
  raise "too many refused turns" if refusals > 3
  tool_results = declined_results(message) # a tool_result for every call
  runner.feed_messages(
    { role: "assistant", content: message.content },
    { role: "user", content: tool_results }
  )
end
```

The limit of three is this app's choice.